**Missing commit history and how to get it back**

Twenty commits for a pull request (`--depth=20`) and one commit for a new branch (`--depth=1`): those are the amounts of history Claude works with when its clones are kept shallow to improve performance. A workflow that needs the whole history has to request it in the `actions/checkout` step that runs ahead of Claude:

```
- uses: actions/checkout@v6
  depth: 0 # will fetch full repo history
```

The depths and the snippet come from the FAQ of Claude Code Action, the GitHub action `anthropics/claude-code-action`.